**I run Claude Haiku 5.5 with thinking off, and my app sometimes edits earlier turns. How do I get mismatched thinking blocks dropped automatically?**

Automatic dropping isn't available in that mode. Claude Haiku 5.5 accepts `thinking: {"type": "disabled"}` at effort `high` or below, but `block_binding` works only with:

```
thinking: {"type": "adaptive"}
```

A request that sends `block_binding` with thinking disabled is a 400, so `drop_block`, the mode that discards blocks whose preceding history changed, can't be used. The handling falls to your code, and you have two choices. Keep the history append-only, so nothing before an existing thinking block ever changes. Or, when you do edit a turn, strip the thinking blocks from that turn onward before you send the request.